# Worked Example: Clearing Three Errors in a Zoom Video SDK for Windows Build

A developer builds a Zoom Video SDK for Windows project from Git Bash and fixes each failure using the Build Errors Guide in the Zoom plugin of Anthropic's knowledge-work-plugins repository. The build command follows the guide's pattern:

```bash
MSYS_NO_PATHCONV=1 "/c/Program Files/Microsoft Visual Studio/2022/Community/MSBuild/Current/Bin/MSBuild.exe" \
    YourProject.vcxproj \
    /p:Configuration=Release \
    /p:Platform=x64 \
    /t:Build \
    /verbosity:minimal
```

The `MSYS_NO_PATHCONV=1` prefix prevents path conversion issues, the full MSBuild.exe path is quoted, and any path with spaces must be escaped or quoted.

**First failure:** `fatal error C1083: Cannot open include file: 'json/json.h'`. The jsoncpp library is either not installed or not in the include path. The developer installs it through vcpkg:

```powershell
git clone https://github.com/Microsoft/vcpkg.git C:\vcpkg
cd C:\vcpkg
.\bootstrap-vcpkg.bat
.\vcpkg integrate install
.\vcpkg install jsoncpp:x64-windows
```

`C:\vcpkg\packages\jsoncpp_x64-windows\include` then goes into Additional Include Directories.

**Second failure:** `error C2065: 'YUVRawDataI420': undeclared identifier`. The class is only forward-declared in some headers, so the developer adds `#include "zoom_sdk_raw_data_def.h"`. Its position follows the exact include order that the guide calls critical, given the SDK headers' dependency issues: `<windows.h>`, then `<cstdint>` for `uint32_t`, then standard library headers, then `zoom_video_sdk_api.h`, `zoom_video_sdk_interface.h`, `zoom_video_sdk_delegate_interface.h` and finally `zoom_sdk_raw_data_def.h`.

**Third failure:** `error C2259: 'MyDelegate': cannot instantiate abstract class`. Some pure virtual methods of `IZoomVideoSDKDelegate` lack implementations. The developer implements all 80+, leaving unused ones empty:

```cpp
class MyDelegate : public IZoomVideoSDKDelegate {
public:
    void onSessionJoin() override { /* your code */ }
    void onSessionLeave() override {}
    void onError(ZoomVideoSDKErrors, int) override {}
    // ... all 80+ methods
};
```